**Keeping the download limit out of users' hands**

When users must not be able to loosen a download limit in Claude Desktop, the in-app configuration window is the wrong place for it, since the user can alter the value there. A machine-scoped profile or policy pushed through device management can't be edited by users. This matters where Claude Desktop is the only program on a device that can reach an SSH host: `all` lets users take files off the host in bulk, so the value should be `limited` somewhere users can't change. The key is `remoteFileDownloads`, read by Claude Desktop 5.1231.0 and later.